**The summarization eval in claude-cookbooks only uses Promptfoo's built-in checks, doesn't it?**

It mostly uses custom ones. The Promptfoo suite in the claude-cookbooks summarization guide has three custom evaluations and only one out-of-the-box test. The custom evaluations are the scripts `bleu_eval.py`, which computes a BLEU score, `rouge_eval.py`, which computes a ROUGE score, and `llm_eval.py`, which uses language models to assess generated text. The single built-in test is Promptfoo's contains method. This mix is possible because Promptfoo offers various built-in test types and also lets users define their own.